When API reports need a design for how a workspace is authorized against an account or property, how selection works across multiple accounts, and how revocation is checked immediately, the API Connections - Automations.app plugin in the Claude marketplace has a skill for that work. Automations.app named it `api-account-permission-planning`.